**How an incoming JWT is matched to a registered issuer**

When a JWT arrives for workload identity federation on the Claude API, Anthropic checks its `iss` (issuer) claim against a value stored on the federation issuer, the organization's record of a trusted OIDC identity provider. Only an exact match counts, so the stored string must be identical to what the provider puts in its tokens. The field that holds this value is `issuer_url`, which is supplied when calling Create Federation Issuer (`POST /v1/organizations/federation_issuers`).